`mcp-agent-connection-plan` is one of the skills in MCP Connections - Automations.app, a Claude marketplace plugin from Automations.app. It prepares an MCP connection plan for an AI host, and the plan uses an authorized workspace connection. Three items are included in what it produces: the supported host configuration, the grant flow and a read-only test.